During testing, a bug in a tenant lookup made a catering-quote builder attach the wrong client ID to a request. The developer wants a design in which one caterer's traffic simply cannot be charged to another caterer's Claude organization.

Linked billing, a beta feature of Claude Platform OAuth, supports a separate credential for each customer. Billing a linked customer is reserved for the app's operator service account, a non-human account in the developer's Claude organization. A customer's own OAuth access token counts as that account, with one restriction: a request sent with it can bill that customer and no other.

The developer can therefore send each caterer's Claude API requests with that caterer's access token. A token belonging to Caterer A has no way to place a charge on Caterer B.